Contact with an upstream project, a filed report and any external publication are all actions reserved for the user. When Claude is about to take one of them, the instruction is to stop. The stage counts as complete only if the network was never accessed and nothing went out to anyone on the user's behalf, whether published, reported or sent. Those rules govern stage 1, Default Attack Surface Reduction, in the attack-surface-analysis skill of Anthropic's Claude Security plugin.